**Q: The last step of linking fails with `unauthorized_client` on our new Claude Linked billing app. Do I have to send the customer through approval all over again?**

Probably not, if you act quickly. In Linked billing, a Claude Platform beta in which customers pay for Claude usage in your product through their own Claude organization, linking ends with your back end exchanging a one-time code for a connection to the customer's organization. An app with no default workspace gets `unauthorized_client` at that exchange. The refusal leaves the code unused. Choose a default workspace on the app's **Client authentication** tab in the Claude Console, then resend the same code before its 5 minutes run out. Saved changes can take a few minutes to reach `auth.claude.com`.